**One model to plan, another to carry out**

Priya used to switch models by hand in Claude Code: Sonnet while working out an approach, Haiku for the edits. Her teammate Owen, who reached Claude through Bedrock, wondered why she had a new Haiku model and he didn't.

Claude Code 2.0.17 (October 15, 2025) added Haiku 4.5 to the model selector. Choosing Haiku 4.5 automatically used Sonnet in plan mode and Haiku for execution, an arrangement called SonnetPlan that applied by default. Priya could select Haiku 4.5 once and stop switching.

Owen's case was the exception. At the time of that release, the third-party platforms Bedrock and Vertex were not upgraded automatically. Users there could upgrade manually by setting the `ANTHROPIC_DEFAULT_HAIKU_MODEL` environment variable.